Shipping patches fast without breaking anything, and fixing only the vulnerabilities that actually matter, are two supply chain goals in Anthropic's "Zero Trust for AI Agents" guide. The first is served by continuous delivery pipelines that put each update through regression tests. The second is served by assessing how reachable the vulnerable code is, which narrows remediation to the smallest relevant set. The guide calls that assessment reachability analysis and recommends using the two practices together.